**A field guide to Claude Console labels for data storage and review**

Administrators working with Enterprise Frontier Safeguards (EFS, in beta) meet five labels in the Claude Console. Each answers a different question.

| Label | Question it answers |
| --- | --- |
| **Anthropic managed** | Does the workspace use storage that Anthropic runs? |
| **Who reviews flagged cases?** | Is Anthropic Human Review on or off? |
| **Storage destinations** | Which buckets are connected? |
| **Sealed Safety Data storage** | Which bucket is the Safety data bucket? |
| **Safety Case and Transcript storage** | Which bucket is the Case bucket? |

**Anthropic managed** is a card. Workspaces on it use Anthropic-managed storage, and Claude models that require 30-day data retention have it as their default.

**Who reviews flagged cases?** concerns Claude Platform workspaces (the Claude API, set up in the Claude Console) on Anthropic-managed storage. Where the Console shows it, picking **Anthropic** lets a small, specialized Anthropic team review what automated safety monitoring finds, while picking **My organization** turns that review off. With EFS, Anthropic Human Review is always off.

The remaining three labels work in sequence. A bucket is first connected under **Storage destinations** on the Data retention page, which makes it a storage destination. It is then assigned a role in a workspace. Selected under **Sealed Safety Data storage**, it holds encrypted prompts, responses, and model reasoning in your own cloud account, the arrangement known as customer-owned storage. Selected under **Safety Case and Transcript storage**, it receives Transcripts and Safety Cases that your team can read.

Two role labels do not imply two buckets. One bucket can take both roles, and a workspace using both settings should have the same bucket in each.